A manuscript-editing app checks whether a book series fits into one request by counting words. The developer's rule of thumb, 750,000 words per million tokens, came from an older Claude model, and a 700,000-word series now proves too large for a 1M-token context window.

The cause is the tokenizer, which splits text into the tokens that a context window counts. The current tokenizer was introduced with Claude Opus 4.7, and on it 1M tokens holds roughly 555k words, or 2.5M Unicode characters. Models before it fit about 750k words in 1M tokens, which is where the old rule came from.

For models on the current tokenizer, the size check should use about 555k words or 2.5M characters. The 700,000-word series exceeds that and has to be split. Both figures are approximate, so the check should leave some margin.